**Q: `last_sync_read_sha` on our Claude plugin marketplace matches our latest commit, so the content was accepted, right?**

Not necessarily. In the Plugins API, `last_sync_read_sha` records the commit that was read by the last synchronization attempt that reached the repository. It is set whether or not the content was then accepted, so check `sync_status` alongside it.

The value can also lag. An attempt that ends as `failed_auth` or `failed_transient` leaves the field unchanged, so it may still show the commit from an earlier attempt.

Null appears in two cases: no attempt has read the repository yet, or the marketplace isn't synchronized from a repository at all, as with a `manual` one. `GET /v1/organizations/plugin_marketplaces` returns both fields on every marketplace object.